**Permission rule allows a program, but not through `xargs`**

*Question:* In my `claude -p` scripts, a permission rule allows a program, but Claude tried calling it through `xargs`, got refused and gave up. Do I have to write extra rules for `xargs`?

*Answer:* Upgrading may be enough. Claude Code 2.1.348 (December 15, 2026) improved this case for both `claude -p` and `dontAsk` mode. When a permission rule allows a program but not through `xargs`, Claude was changed to run the program directly instead of giving up. The improvement works by dropping `xargs` and using the direct call that your rule already permits. It was announced for `claude -p` and `dontAsk` mode specifically.